A label can hide part of a group's membership: in an example Claude rate limit response, the entry named `Claude Opus 5.5` lists both `claude-opus-5-5` and `claude-opus-5-6`, and the two share its limits. Membership is therefore read from the `models` list, which holds each model ID and alias that counts against the shared limits. Entries such as the batch group lack `display_name` and show `"models": null`. Only entries of type `model_group` in the Rate Limits API, part of the Claude Admin API, carry the list and the label.